**Safety work that stays with you in a Claude desktop agent**

Four protections don't arrive with the library when you use the beta SDK computer toolset in Python or TypeScript. You must sandbox the desktop in a container or VM, keep command-running programs such as terminals and launchers away unless needed, reject unreasonable input in your driver code, and distrust screen content. Only the fifth protection, holding back consequential actions like purchases until they're approved, is applied by the SDK, and it works through a function you provide: `confirm`.